**Added signing keys in the Access Transparency transparency log**

An added key is a checkpoint signing key that Anthropic introduces beside the current one in the Compliance API's Access Transparency transparency log (beta). Adding differs from rotating, where a new key takes the place of an old one. The listing time differs as well: `log_keys`, the key array from `GET /v1/compliance/transparency_log/keys`, lists an added key after it starts signing, whereas a planned rotation lists the new key before its first signature.